**We maintain 200 lines of MCP-to-Claude mapping code. Can we delete it?**

*Our TypeScript service talks to a Model Context Protocol (MCP) server and reshapes its tools, prompts and resources by hand before each Claude API call.*

Much of that boilerplate is what the Anthropic TypeScript SDK's MCP helpers replace. They convert MCP types to Claude API types, and all four come from one beta import path:

```typescript
import {
  mcpTools,
  mcpMessages,
  mcpResourceToContent,
  mcpResourceToFile
} from "@anthropic-ai/sdk/helpers/beta/mcp";
```

`mcpTools` handles a server's tools, `mcpMessages` handles the messages of a prompt, `mcpResourceToContent` turns a resource into message content, and `mcpResourceToFile` prepares a resource for a file upload. Keep some error handling: `mcpMessages()` and `mcpResourceToContent()` throw `UnsupportedMCPValueError` on values that the Claude API doesn't support, such as a resource link.